**Running stripped-down scripted calls in Claude Code**

A script that calls Claude Code with `-p` may have no use for hooks, LSP (Language Server Protocol), plugin sync, skill directory walks or auto-memory. Version 2.1.81 (March 20, 2026) introduced a way to leave all of them out: the `--bare` flag. Authentication was the constraint to plan for. Neither OAuth nor the keychain could be used, which meant providing `ANTHROPIC_API_KEY` or passing an `apiKeyHelper` through `--settings`.